A mobile developer asked Claude Code to survey a large codebase, and it handed part of the job to a helper agent. In the trace, she sees only a few calls at the top level and wonders where the helper's work went.

It sits deeper in the tree. In Claude Code's beta tracing, when the Agent tool (or the legacy Task tool) spawns a subagent, the subagent's `claude_code.llm_request` and `claude_code.tool` spans nest under that tool call's `claude_code.tool.execution` span. She opens the `claude_code.interaction` root span, finds the `claude_code.tool` span for the Agent call, and expands its `claude_code.tool.execution` child to see the subagent's API calls and tool calls.

Code Mode follows a similar pattern: calls from code nest under the `REPL` tool's `claude_code.tool.execution` span.